**Q: Where do the prompts in the Claude Code prompt library come from? I assumed they were community submissions, and I'd prefer to learn the technique than paste other people's text.**

They come from Anthropic's own guides. The library collects its prompts from various Anthropic guides, including Common workflows, Best practices, and How Anthropic teams use Claude Code.

The library also supports learning the technique. Select a prompt's title and read the **Why this works** explanation, which shows the pattern behind that prompt so that you can write your own. The prompts are meant as starting points rather than scripts, so once you understand the pattern, you can adapt the wording to the task you have in Claude Code.